When a participant ends a share, a Windows app using the Zoom Video SDK should end its subscription too. The steps in the Zoom plugin's guide, from Anthropic's knowledge-work-plugins repository, are to take the canvas from the share action `pShareAction` delivered to `onUserShareStatusChanged` and unsubscribe the window `shareHwnd` from it. The status value that signals this moment is `ZoomVideoSDKShareStatus_Stop`.

```cpp
IZoomVideoSDKCanvas* shareCanvas = pShareAction->getShareCanvas();
if (shareCanvas) {
    shareCanvas->unSubscribeWithView(shareHwnd);
}
```